**We acquired a team on a different email domain and want their account events in the Compliance API Activity Feed. What's the process, and any catch?**

Verify their domain by following the **Verify your domain(s)** step in the Set up single sign-on (SSO) guide. The feed then records account-level activities, such as sign-outs and trusted-device changes, for members on that domain.

The catch is serious if your parent organization requires SSO. A newly verified domain inherits that requirement for the same products, and it reaches everyone with an address on the domain, whether or not they are members. Anyone who hasn't been set up in your identity provider will be unable to sign in, so check that setup before you verify.